**We're adding a Fable model alongside Haiku 4.5 in one codebase. Will leftover thinking be handled the same way on both?**

Not by default. If a Claude API request omits the `clear_thinking_20251015` strategy, all Fable and Mythos models keep all prior thinking. So do Claude Opus 4.5 and later, Claude Sonnet 4.6 and later, and Claude Haiku 5.5 and later. Claude Haiku 4.5, by contrast, keeps thinking only for the turn in progress. For code spanning multiple model classes, include `clear_thinking_20251015` (thinking block clearing) and set `keep` explicitly instead of depending on each model's default. The strategy is part of context editing, which is in beta and requires the header `context-management-2025-06-27`.